# Incident review (hypothetical): duplicate accounts after adding Claude sign-up to a connector

**Summary.** An invoicing product already let customers sign in with Claude, which is a Beta Service whose behavior can change. To let new users sign up while adding the product's connector in Claude, an engineer created a second OAuth app in the Claude Console. Existing customers who then added the connector received a second, empty account.

**Cause.** An OAuth app identifies a person with a value called `sub`, and each app issues a different one for the same person. The product keyed accounts on `sub`, so the new app made returning customers look like strangers.

**What should have happened.** One app serves both the product and the connector. It is selected by the first case that fits:

1. The product already supports signing in with Claude: open that app. A separate app for Linked billing doesn't change this.
2. It doesn't: create an app that is a confidential client.

The first case applied here.

**Remediation, with its risks.**

- The existing app needs a redirect URI that points to the connector's authorization server. None of its registered URIs does, so one must be added on the **Settings** tab and stored with **Save changes**. Because the app is live, the addition can start a review, and a review can limit sign-in to test users.
- The team must read **Who can link** on the same tab. If it says **Limited to your organization**, the app has to be opened to other people. Until Anthropic approves it, that step can block members who aren't test users from signing in.